**A test that passes for the wrong reason**

Oleg, a QA engineer, wants to know what his team's agent forgets after its history is summarized. He quizzes it at the end of each run, and it answers nearly everything.

His method can overstate what survived. The agent uses compaction on the Claude API (`compact_20260112`, beta flag `compact-2026-01-12`), which replaces older turns with a summary. By the end of a run, the context can also hold files read after compaction fired, so a correct answer may come from a later read.

To measure the cost of compaction, Oleg inspects the summary text itself, the `content` of the compaction block. The Claude Cookbook (March 20, 2026) did this in Python, where `compaction_run.events` is the tutorial's own run log:

```python
compaction_events = [e for e in compaction_run.events if e["kind"] == "compaction"]
summary_text = compaction_events[-1]["summary"]
survived = "killifish" in summary_text.lower()
```

If the list is empty, compaction didn't fire and the check is skipped.